A university registrar at a mid-sized college has been asked by her president to find out whether any large school has handed an AI assistant to everyone on campus instead of a pilot group, and what it did next. Syracuse University is one answer. According to Anthropic's Claude Enterprise case study, this private research university in New York, with more than 20,000 students, gave every student, faculty member, and staff member a Claude license in October 2025 as part of a university-wide digital transformation. Two lines of work ran at the same time. The university concentrated on training, governance and integrating AI into the classroom. Meanwhile its data and AI team began building custom applications on Claude's models and connecting them to institutional data, with the aim of supporting advising, fundraising and operations.